The code is all there, yet `notes/benchmarks.csv` and a folder of generated diagrams have disappeared. A developer at a chess-training site reopened an agent session after a month away, and the half-restored state looks like corruption.

It is the normal result of a session outliving its storage. On Docker Compose, self-hosted Claude Managed Agents give each session a `/workspace` volume, and an idle session with no tool call waiting loses it 7 days after its last turn unless `CMA_SANDBOX_WORKSPACE_KEEP` says otherwise. A session that continues without its volume gets new clones of its Git repositories and none of its other files.

The benchmarks and diagrams were never pushed, so they must be regenerated. From now on the agent should commit and `git push` such files, or upload them, before the session sits idle.